Suppose your code marks a message block for prompt caching on each turn, and six turns later the server-held conversation has expired with a 404 `thread_not_found`. Your saved history now contains six markers, more than the 4 that a request on a Claude message thread (beta, header `message-threads-2026-08-12`) may carry. Before sending that history in a new create request, delete the marker from every earlier message and leave one on the final block. The rule applies to `cache_control` breakpoints that you put on message blocks yourself.